Anthropic's article on agentic coding, the practice of having AI agents execute development tasks autonomously, claims that it cuts developer onboarding from weeks to one or two days. Someone new to a codebase asks an agent to explain the system architecture, trace feature implementations or clarify design patterns, and gets answers without interrupting senior team members. The article adds that the traditional bottleneck, where only a few senior engineers understand critical systems, disappears.